Dana administers a research group's shared drive and wants to recognize quarterly notes at a glance when they land in the folder. The earnings-analysis skill, which belongs to the earnings-reviewer plugin in Anthropic's financial-services repository, specifies this file name pattern for its DOCX report:

```
[Company]_Q[Quarter]_[Year]_Earnings_Update.docx
```

The company name comes first, then the letter Q with the quarter, then the year, and the name ends in `_Earnings_Update.docx`. Underscores separate the parts. The skill gives one example:

```
Nike_Q2_FY24_Earnings_Update.docx
```

In that example, Nike fills the company slot, 2 is the quarter, and FY24 stands in the year position. The file so named is the skill's primary deliverable, the 8-12 page earnings update report.